# Exercise: plan the update for an agent with an advisor

**Problem.** Using the Python SDK for Claude Managed Agents (beta), you have retrieved an agent into the variable `agent`. You want it on `claude-opus-5-6` at `medium` effort, keeping its `"us"` inference geo pin. You have also rewritten its system prompt. The agent has an advisor, a second model that it consults, and the advisor's current model doesn't pair with the new one. How many updates do you send, and what goes in them?

**Solution.** Send one. The model part looks like this:

```python
updated_agent = client.beta.agents.update(
    agent.id,
    version=agent.version,
    model={
        "id": "claude-opus-5-6",
        "effort": "medium",
        "inference_geo": "us",
    },
)

print(updated_agent.model)
```

The `model` value is an object holding the new ID and each chosen setting. The `effort` and `inference_geo` entries reflect this exercise's choices and can be changed or removed. To keep fast mode on a model that supports it, add `"speed": "fast"`.

The snippet is still incomplete for this agent. The prompt change belongs in the same update, and the advisor change must be there too. The two models have to form a valid pair after the update, so changing the agent's model alone returns a 400 error.

**Follow-up.** What do you send for the advisor? Look at the type of the retrieved `multiagent` block:

| Type | Send | Settings you omit |
| --- | --- | --- |
| `multiagent_20261001` | Only `type` and `advisor` | Kept |
| `coordinator` | The whole retrieved block, with the advisor's new model | Take their defaults |

On Amazon Bedrock, parts of this procedure don't apply as written.